Conservative reading of default guidance helps in one domain and hurts in another. When Claude Haiku 4.5 acts as executor (the model performing the task) with the beta advisor tool on the Claude API, it rarely calls the stronger advisor model. A research or lookup agent is well served by that restraint. A coding agent is not, because it misses early consults that dependably justify what they cost. Anthropic's answer for the coding case is a separate system prompt, the alternative Haiku coding prompt.